An ad-platform engineer has a house rule that applies only to campaigns in one state. Nothing in the banner says where it will run, but her booking system already knows.

The Claude Cookbook guide "Content policy enforcement with Claude" puts such placement facts in a second, smaller schema called the context schema. It covers where an ad runs, its channel, and whether the advertiser is managed or self-serve. Her application code passes these values in when it asks the rule engine for a verdict, and Claude extracts nothing for them. The Python notebook's context fields are `country`, `state`, `channel` (`display`, `social`, `video`, `email`) and `advertiser_tier` (`managed`, `self_serve`). A rule's `scope` can read them, so a rule applies "only in New Jersey" with this assertion:

```json
{"field": "state", "op": "eq", "value": "NJ"}
```